**Q: Which browsers does Zoom Cobrowse SDK work in? Some of our users are on older machines.**

According to the zoom-cobrowse-sdk skill in the partner-built Zoom plugin (GitHub repository `anthropics/knowledge-work-plugins`), the Zoom Cobrowse SDK supports four browsers, each from a minimum version:

- Chrome 80+
- Firefox 78+
- Safari 14+
- Edge 80+

Internet Explorer is listed as not supported. For older machines, check the browser and version against those minimums: Chrome and Edge share the same floor of version 80, Firefox needs 78 or later, and Safari needs 14 or later. Anyone still on Internet Explorer would have to move to one of the four supported browsers.